A developer signs in to the Claude API with `ant auth login`, yet later commands from the Anthropic CLI (`ant`) authenticate with some other credential. The top cause is an old `ANTHROPIC_API_KEY` or `ANTHROPIC_AUTH_TOKEN` still exported in the environment, since either variable outranks all saved login profiles. Only a profile named through the `--profile` flag escapes this, and only on `ant` 2.17.0 or later. Two signals reveal the problem: a note that `ant` writes to stderr, and the winning source reported by `ant auth status`.